A developer building a meeting-notes product on Claude Platform sketches a design with two wishes for a single workspace: encrypt stored data with a key from the company's own cloud, and have the workspace retain no data. He assumes both settings can simply be switched on together.

The first wish maps to customer-managed encryption keys (CMEK), where Anthropic uses a key the customer creates in AWS KMS, Google Cloud KMS, or Azure Key Vault to encrypt certain data at rest. It comes with a condition that conflicts with the second wish: on Claude Platform, a workspace that has a key must retain data. He needs to settle whether retention is acceptable for this workspace before attaching anything. The order matters because attachment is permanent, with no option to remove or replace the key afterward.